**After we offboard someone from Claude, does their data drop out of our organization's data exports?**

Their data stays in. When a user is removed from a Claude Team or Enterprise organization, that user's data is still included in any data exports run by the organization's Primary Owner, even though remaining members can no longer open the user's chats.

Enterprise organizations have one more condition to keep in mind. The removed user's data remains subject to any custom data retention settings that the organization has configured, and those settings may affect what the Primary Owner can export.